Not every Claude Platform integration with user profiles has to send customers to Anthropic's Verification Portal. Two situations make it skippable: no end customer needs an Anthropic program, such as the Cyber Verification Program, through your platform, or your organization isn't enabled to create the links. The step being skipped is creating an enrollment link. If Anthropic has said that your customers apply for zero data retention (ZDR) through the link, plan for ZDR on its own terms, because its conditions and its status field are separate from the rest.